Four grade bands decide the structure of a science lesson before it is drafted. Mathematical modeling, extended investigations and societal/ethical dimensions belong to 9–12. Quantitative reasoning, formal argumentation and integration across disciplines belong to 6–8. The transitional 3–5 band introduces written Claim-Evidence-Reasoning along with mechanistic models and simple data analysis, while K–2 works with concrete phenomena, oral and drawn models and sensemaking facilitated by the teacher. Anthropic's `k12-lesson-plan-creation` skill sets out these bands in `references/science.md` and calls grade band "the primary structural branch".